IAM assumed roles are the identity-federated authentication path for Claude in Amazon Bedrock, with sessions limited to 12 hours at most. The developer signs in through the corporate identity provider and then assumes the IAM role that an administrator configured. AWS STS issues temporary credentials, and the developer uses them to sign requests to the `bedrock-mantle` endpoint.